`create_s256_code_challenge`, imported from authlib's `authlib.oauth2.rfc7636`, derives the code challenge from the code verifier in Python code for a Sign in with Claude (beta) pushed authorization request. The random values around it come from `secrets.token_urlsafe`, with an argument of 32 for `state` and `nonce` and 64 for the verifier. All four are generated again on each click:

```python
import secrets

from authlib.oauth2.rfc7636 import create_s256_code_challenge

state = secrets.token_urlsafe(32)
nonce = secrets.token_urlsafe(32)
code_verifier = secrets.token_urlsafe(64)
code_challenge = create_s256_code_challenge(code_verifier)
```